**Q: Our paid social leads jumped after we spent more, though each lead cost more too. That means the channel is scaling, right?**

No, at least not by the reasoning in the growth-pulse skill from Anthropic's small-business plugin. Its gotchas file says that rising spend together with rising cost per lead means the channel is saturating, that is, running out of audience rather than scaling.

The file's example: leads rose from 29 to 47, but spend went from USD 900 to USD 3,200 and cost per lead went from USD 31 to USD 68. Volume rose because spend rose, while efficiency collapsed. The file calls "It's working, spend more" the single most expensive wrong call the skill can make.